A family-history app turns dates and census notes into readable biographies, streaming Claude's prose from a Rust backend. When a biography stops midway, the developer converts the error to a string and searches it for keywords to guess what went wrong. The guessing is fragile.

The Claude API Rust SDK offers a typed answer. An API error in the middle of a stream is represented by the variant `anthropic::StreamError::Event`, and that variant exposes `kind()`. The backend can check whether a failure is `anthropic::StreamError::Event`, which marks it as an API error raised during streaming, and then call `kind()` to get the kind of error without parsing text.

One warning affects how the result is used: the SDK does not retry a stream once it has started. After reading `kind()`, the app itself chooses whether to request the biography again or show the user a failure notice.